Brake jobs, oil changes and transmission work should each form a group in the eval report for a garage's Claude-based repair-estimate explainer. The developer's export script sorts labels alphabetically, so the rows end up clustered under vehicle type.

The fix is in the order of the labels. Version 2 of the hillclimb state schema for `state.json` replaced the singular `category` field of v1 with `tags`, an ordered array on each `Example` (one test case). The report UI clusters rows by `tags[0]`, the primary grouping key, and treats every later entry as a secondary filter. The script should stop sorting and put the repair type first:

```json
{
  "id": "est-31",
  "prompt": "Explain this brake estimate in plain words.",
  "tags": ["brakes", "suv"],
  "results": { "baseline": [] }
}
```

Rows now cluster under `brakes`, and `suv` remains available for filtering.